Rosa runs infrastructure for a property management group whose Claude model is deployed in Microsoft's cloud. She wants leasing staff in Word to call that deployment and needs the exact address for the firewall ticket. The Foundry direct path of the Claude for M365 add-in calls the organization's Microsoft Foundry resource (formerly Azure AI Foundry) directly.

Its inference endpoint follows this pattern, with `<resource>` replaced by her resource name:

```
<resource>.services.ai.azure.com
```

Rosa allows that domain along with the ones every third-party (3P) deployment requires. If her group later places its own gateway or proxy in front of Foundry and sets it in `azure_base_url`, she allows that gateway URL instead. Connections made while `azure_base_url` is set do not call `<resource>.services.ai.azure.com`.